If Claude can still read Teams channel messages after an administrator blocked chat reading, the permission left in place is ChannelMessage.Read.All. Blocking chats covers only Chat.Read, Chat.ReadBasic, ChatMember.Read and ChatMessage.Read, so channels need that additional revoke. Preventing Claude from sending anything in Teams is a different change: remove ChatMessage.Send, ChannelMessage.Send and Chat.Create. All of these are revoked in Microsoft Entra, for work or school accounts using the Microsoft 365 connector.